**Edited `cma-values.yaml` for the egress gateway (self-hosted Claude Managed Agents, Kubernetes). How do I roll it out, and what if Helm complains about replicas?**

Apply the sandbox-side gateway settings with this upgrade, run from the top directory of the installed release's archive:

```bash
helm upgrade cma kubernetes/chart --namespace cma -f cma-values.yaml --wait
```

The upgrade can halt on a conflict over `.spec.replicas`. Should that happen, scale the dispatcher deployment to one replica and repeat the same upgrade:

```bash
kubectl -n cma scale deployment cma-dispatcher --replicas=1
helm upgrade cma kubernetes/chart --namespace cma -f cma-values.yaml --wait
```

If you scaled `cma-dispatcher` to zero earlier while removing the sandboxes of old sessions, this upgrade is what starts it again.